The label "placeholder rate — not confirmed" marks a cost sheet, and each affected line on it, that was priced on a provisional rate. Such a rate is acceptable when the plant itself recorded it at onboarding, with its assumption, in the `## Plant context` block. It must also be named among the assumptions and among the gaps, where its value is never shown. A figure the model pulls from a benchmark or a lookup does not qualify and is refused. Running on a placeholder is an expected state for quote-build, the make-to-order quoting skill in Anthropic's Claude for Manufacturing plugin.